# Design review: a fallback chain built from older Claude models

In December 2026, a team reviewed a Python service that calls the Claude API and tries the next model in a list whenever a request fails.

```python
MODEL_CHAIN = [
    "claude-opus-4-5-20251101",
    "claude-opus-4-1-20250805",
    "claude-opus-4-20250514",
    "claude-sonnet-4-20250514",
    "claude-3-opus-20240229",
]
```

**Finding 1: every fallback was already retired.** A retired model is unavailable, and the Messages API answers with a 404 `not_found_error`.

- Claude Opus 4.1 was deprecated on June 5, 2026 and retired on August 5, 2026. Its recommended replacement is `claude-opus-4-8`.
- Claude Opus 4 and Claude Sonnet 4 were deprecated together on April 14, 2026 and retired on June 15, 2026. Anthropic recommends `claude-opus-4-8` for the first and `claude-sonnet-5-5` for the second.
- Claude Opus 3 was deprecated on June 30, 2025 and retired on January 5, 2026, and it also maps to `claude-opus-4-8`.

**Finding 2: switching platforms would not extend the primary model's life on the proposed targets.** One engineer suggested moving Claude Opus 4.5 traffic to Claude Platform on AWS or to Claude Models on Google Cloud (Anthropic managed). The November 23, 2026 announcement gave both the same January 22, 2027 retirement date as the Claude API. Amazon Bedrock and Claude Models on Google Cloud (Google managed) are partner-operated and set their own dates, which have to be checked separately.

**Revision.** The three retired Opus entries collapse into one. The primary becomes Claude Opus 5.6, or `claude-opus-5-5` if the organization can't meet Claude Opus 5.6's data retention requirement.

```python
MODEL_CHAIN = [
    "claude-opus-5-6",
    "claude-opus-4-8",
    "claude-sonnet-5-5",
]
```